If you open the "+" menu in a new Claude chat and find no memory option there, one of four conditions can explain it: your account has memory off, your organization has memory off, your plan doesn't come with memory, or the chat is an incognito one. (On Claude Mobile, the switch may also be behind "More".) The option is hidden in those cases because it exists solely to disable memory for a single chat. The per-chat "Memory" control offers no way to enable memory that is off at a higher level.